A contract-review tool lets a user upload a 50-page agreement and ask one question after another. Each question resends the whole agreement, and the developer wants to stop paying full processing time and cost for identical text.

Prompt caching on the Claude Messages API fits, because the agreement is a stable prefix and only the question changes. Pass `system` as a list of text blocks: instructions first, then the document in a final block carrying `cache_control`, which marks where the cached prefix ends. In the Python SDK:

```python
client = anthropic.Anthropic()

response = client.messages.create(
    model="claude-opus-5-6",
    max_tokens=1024,
    system=[
        {"type": "text", "text": "You analyze legal documents."},
        {
            "type": "text",
            "text": "Here is the agreement: [full text of the agreement]",
            "cache_control": {"type": "ephemeral"},
        },
    ],
    messages=[{"role": "user", "content": "What are the key terms?"}],
)
```

The entire system message, instructions and document together, is cached. The user's question comes after the breakpoint and stays uncached.